**When to call `uv` directly in the Anthropic Python SDK repository**

Two jobs justify running `uv` by hand in anthropic-sdk-python: adding a dependency and running an ad hoc script. Formatting, linting and testing are not among them, according to the repository's CLAUDE.md, even though the project's scripts use `uv` underneath. For those tasks a contributor goes through the scripts, and any pytest arguments are handed to the test script. The four entry points are:

```sh
./scripts/bootstrap
./scripts/format
./scripts/lint
./scripts/test
```